Helen runs staff training at a company on Claude Enterprise. She hears that the Primary Owner is "going unified" next month and starts rewriting her guides, assuming everyone's chat window will merge with Cowork on that day.

Two similar names are behind the mix-up. "Unified Claude" is a product experience that combines chat and Cowork in one. The "unified HIPAA configuration" is an organization setting on Enterprise plans that lets the organization's Business Associate Agreement (BAA) with Anthropic cover chat, Claude Code, Cowork on members' computers and several cloud features under one configuration.

An organization can have the configuration without turning on unified Claude. Helen should ask which of the two is planned. If an Owner does turn on unified Claude, the BAA covers it only when the unified HIPAA configuration has also been applied.